**Code review dispute: move only the sandbox calls that actually fail?**

*My reviewer wants to leave any Claude API call that returns success from our `limited`-networking Managed Agents sandbox and migrate only the broken ones. Reasonable?*

Success today is the wrong test. Some of the errors from the Claude API restrictions reach Managed Agents (beta) sandboxes in stages, so a call can work now and still have to move. The API also accepts many affected calls before December 14, 2026. Judge each call by what it does and by which Claude organization owns its credential. Compare your calls with the published list of Claude API calls that fail from limited sandboxes, which also says when each error applies, and move the listed ones whether or not they currently succeed.